**Claude Code and the Code tab with plugins and skills turned off**

The Code tab of Claude Desktop and the Claude Code command line are both affected when a Claude Team or Enterprise organization turns off plugins and skills under Policy in Organization settings. Code tab sessions start without the plugins and skills that sync from the organization and from members' accounts. The command line stops loading the plugins it syncs from members' claude.ai accounts. One exception applies in the Code tab: plugins that a member installed with Claude Code on their own computer still load.